**One place to send tasks, updates, and stray ideas**

A single task, a handful of tasks together, a status update, or a half-formed thought can all be sent to the same spot when you use Projects in Claude Code (public beta for Pro, Max, Ultra, Team, and Enterprise plans). Claude handles the routing of every message, while the work is done by threads, which are sessions running in parallel that report back to you. The spot that receives all of this input is the project conversation.